Developers who expect a server-side list of pending jobs, a timer or a long-lived connection for slow Claude tool calls will find none of them. Between the moment an application reports a call as running and the moment it sends the outcome, the Messages API has no open connection, no clock on the wait and no way of telling you what remains unfinished. Each call's state is taken solely from the conversation you send in `messages`. This is how async tools work on supported models, Claude Sonnet 5.6 among them.